A podcast show-notes generator logs the character length of each reply, and its developer is guessing from that how much Claude reasoned before answering. The Claude Messages API reports the actual counts in the response's `usage` object. In the Python SDK, output tokens are at `response.usage.output_tokens`, and thinking tokens are at `response.usage.output_tokens_details.thinking_tokens`.

```python
client = anthropic.Anthropic()

response = client.messages.create(
    model="claude-opus-5-6",
    max_tokens=16000,
    output_config={"effort": "medium"},
    messages=[{"role": "user", "content": "Draft show notes for an episode on bees."}],
)
details = response.usage.output_tokens_details
thinking = details.thinking_tokens if details else 0
output = response.usage.output_tokens
```

The `if details else 0` guard records zero thinking tokens when the details are missing. With both numbers logged, the developer can see how thinking changes across levels of effort, the setting for how many tokens Claude spends on a response.